When an RBAC Group's Claude Code managed settings are deleted successfully through the Claude Code Managed Settings API (in beta, for Claude Enterprise organizations only), the response has status 200 and a short body such as this one:

```json
{"rbac_group_id": "rbac_group_012rppKaSVsmTo6NqRDXQXNF", "type": "claude_code_rbac_group_managed_settings_deleted"}
```

The `rbac_group_id` field gives the group's ID, while `type` never varies from `claude_code_rbac_group_managed_settings_deleted`. This response object is called `BetaDeletedClaudeCodeRBACGroupManagedSettings`.